Adaeze runs a Model Context Protocol (MCP) server over a warehouse catalogue with thousands of part names. When a clerk types a single letter into a prompt argument, hundreds of parts match, and her first draft sends all of them back in database order.

MCP completion sets two rules that change this draft. First, the `values` array in the reply to a `completion/complete` request holds a maximum of 100 items per response. Second, the values are ranked by relevance, so the best candidates lead the list. Adaeze should rank the matching part names and return no more than 100 of them. She can use the optional `total` field to report how many matches are available and the optional `hasMore` boolean to show that additional results exist.